**One line for a working MCP server in Python**

An MCP server has to manage tool definitions, accept client connections and route messages. In version 1 of the MCP Python SDK, installed as `"mcp[cli]<2"`, a single line of initialization produces a server capable of all three. The call passes a name such as `"DocumentMCP"` and a log level such as `"ERROR"`:

```python
mcp = FastMCP("DocumentMCP", log_level="ERROR")
```

The class behind it is `FastMCP`, brought in with `from mcp.server.fastmcp import FastMCP`. That import works only on version 1, since version 2 calls the class `MCPServer`.